For work with files and documents, one contract plugin on the Claude marketplace offers Claude the tools `upload_file_to_lumin`, `lumin_markdown2pdf` and `search_lumin_documents`. For user and workspace information, it offers `get_lumin_user_information` and `get_workspace_info`. These five are part of a set of 16 tools in total, all listed under Lumin, the plugin that brings contracts, templates, e-signatures and PDFs into a Claude chat.